Credentials for an MCP server do not belong on the agent in Claude Managed Agents. The agent declares the server's name and URL without auth, while the credentials for that URL are kept in a vault. The two come together at session creation, when the session attaches the vault or vaults. Java code using the Anthropic SDK's beta sessions API does this with `.addVaultId(vault.id())`.

```java
var params = SessionCreateParams.builder()
    .agent(agent.id()) // agent declares the MCP server
    .environmentId(environment.id())
    .asyncTools(BetaManagedAgentsSessionAsyncToolsEnabledParams.builder().build())
    .addVaultId(vault.id()) // vault holds the credentials
    .build();
var session = client.beta().sessions().create(params);
```